Timing matters when a Claude Managed Agents (beta) client replies to tool calls seen on the session stream. If the tools are async, the reply belongs at the event of the individual call. If the call was cross-posted to the primary thread by a thread of a dynamic workflow run, which processes work with many pieces, the reply is likewise due on arrival. In both cases the handler should be driven by the call's event, not held back for a `requires_action` idle.